**`display_name` in `anthropic_beta_rbac_roles`**

`display_name` is a read-only String on each item returned by the `anthropic_beta_rbac_roles` data source in the Anthropic Terraform provider (public beta). It holds the name of the RBAC (role-based access control) Role. For a built-in role, that value is Anthropic's name for the access that the role grants. The provider's documentation warns that Anthropic may change this name and advises storing the role's `id` to keep a lasting reference to a role.